Elena, a release manager, added `--permission-prompts none` to an unattended `claude -p` job. Now she is trying to work out why some commands ran, others were refused, and her approval service never received a request.

Claude Code follows a fixed order under this flag. It first applies the permission rules and the permission mode of the run, so calls those already allow go ahead. A call that still needs approval is then denied, and the permission host is not asked. A permission host is an Agent SDK app's `canUseTool` callback or an MCP tool passed with `--permission-prompt-tool`. The one exception is a `PermissionRequest` hook: if such a hook allows the call, it runs.

To let a refused command through, Elena can cover it with a permission rule, such as an `--allowedTools` entry, or have a `PermissionRequest` hook allow it.